**`runner_pool_restricted`: what triggers it and who can act**

`runner_pool_restricted` comes with a `400` from the Claude Tag API (beta, Claude Enterprise organizations only). It concerns a restricted pool, meaning a self-hosted runner pool that only some members may use. The API returns it when a request puts a Slack channel or workspace on such a pool, or changes or clears the environment of a channel or workspace already on one. An organization owner makes those moves in claude.ai. A refused request that also set the channel up gets `slack_channel_set_up_settings_refused` instead.